**`ANTHROPIC_BASE_URL`**

`ANTHROPIC_BASE_URL` is an environment variable that tells Claude Code and the Agent SDK to send sampling requests to your proxy instead of directly to the Claude API:

```bash
export ANTHROPIC_BASE_URL="http://localhost:8080"
```

The proxy receives plaintext HTTP requests. It can inspect and modify them, including injecting credentials, and then forwards them to the real API. The method is simple, but it covers only sampling API requests.